`CustomID` is the field in the Anthropic Go SDK that identifies a request inside a Claude Message Batches API batch. The developer sets it on each request, for example `CustomID: "request-1"`, and it comes back on the matching result. Because results arrive in any order, `CustomID` is the key for pairing them with requests, and position must never be used.

```go
result := stream.Current() // stream from ResultsStreaming
fmt.Println(result.CustomID)
```